Request rate and input token rate are overridden, while output token rate is inherited: that is the pattern in Anthropic's sample overrides-only response for one Claude workspace in the Rate Limits API. Where the organization allows 4000 requests per minute, the workspace has 1000, and where the organization allows 10000000 input tokens per minute, the workspace has 500000. With no `output_tokens_per_minute` item in `limits[]`, the organization's output limit applies. The pattern appears twice, under the groups labeled "Claude Opus 4.x" and "Claude Opus 5.5".